**A `role: "system"` message in a tool loop (Claude API)**

A `role: "system"` message carries an operator instruction in the middle of a conversation, on models that accept system messages. During a tool loop with preserved thinking, it comes third: first the assistant turn with `thinking` and `tool_use`, next the user turn with `tool_result`, and then the instruction.

```json
[
  {
    "role": "assistant",
    "content": [
      { "type": "thinking", "thinking": "", "signature": "..." },
      {
        "type": "tool_use",
        "id": "toolu_01",
        "name": "run_tests",
        "input": { "path": "tests/" }
      }
    ]
  },
  {
    "role": "user",
    "content": [
      { "type": "tool_result", "tool_use_id": "toolu_01", "content": "2 failed, 48 passed" }
    ]
  },
  {
    "role": "system",
    "content": "Plan mode is off. You can edit files."
  }
]
```